The Activity Feed, part of the Compliance API, is an audit log for the whole organization, and access transparency events are among its entries. On Claude Platform on AWS it is read with this request:

```text
GET /v1/compliance/activities
```

AWS IAM authorizes the call through the `ListComplianceActivities` action in the `aws-external-anthropic` namespace. Holding the action is not sufficient by itself: the route keeps returning an error until the Compliance API has been set up for the organization.